# Troubleshooting: a settings change seems to be missing from Compliance API results

**Symptom.** A script reads `GET /v1/compliance/activities` from the Compliance API and scans `ClaudeOrganizationSettingsUpdated` activities for a particular setting. An admin says that the setting was changed, yet the script finds no match.

**How matching works.** The activity's `updates` array contains one object per changed setting, identified by its `type` field, alongside the optional, nullable `previous_value` and `current_value`. Several settings with similar names have separate identifiers, and a script that checks one will not see the other.

**Check 1: remote control has two entries.** A change to the Claude Code remote control setting itself appears as `"claude_code_remote_control_enabled"`. A change to the remote control auto-enable default appears as `"claude_code_remote_control_default_enabled"`. If the admin altered the default, the script needs the second identifier.

**Check 2: trusted devices are recorded per product.** Claude Code's trusted devices setting is `"claude_code_trusted_devices_required"`, while Cowork's trusted devices enforcement setting is `"cowork_trusted_devices_required"`. A filter on the `claude_code_` prefix drops the Cowork change, and a filter on the `_enabled` suffix drops both.

**Check 3: analytics and metrics are different settings.** The Claude Code GitHub analytics setting is `"claude_code_github_analytics_enabled"`. The Claude Code metrics logging setting is `"claude_code_metrics_logging_enabled"`.

All six of these update types carry a boolean or null in each value field. A test such as `if update.get("current_value"):` in Python skips changes to false or null, so the match should be made on `type` instead.

**Check 4: paging.** A page can hold fewer than `limit` activities while `has_more` is `true`. The script must keep paging until `has_more` is `false`.